A `slack_channel` object in the Claude Tag API (beta, Claude Enterprise only; it manages Claude as a Slack teammate) describes configuration through two fields. `settings` contains only what the channel itself stores and leaves out anything inherited. `sources` names the level that each stored value comes from. When `enabled` is `null`, the channel inherits whether Claude is on, so the object's `settings` can't answer that question. To check, read what applies in the channel.